**Design note: where the Claude apps gateway sits on the network**

*Decision.* The Claude apps gateway, the self-hosted service that Claude Code clients sign in to for model access, is deployed on the private network behind an internal load balancer or VPN. Its hostname resolves to private IPs only.

*Reason.* A gateway that Claude Code trusts can push settings that run commands on developer machines. Because of that power, the `/login` command refuses a gateway on a public address.

*What counts as private.* `/login` requires the gateway's hostname or IP address to resolve only to these:

- RFC 1918 ranges
- link-local ranges
- CGNAT space, `100.64.0.0/10`
- IPv6 ULA space, `fc00::/7`
- loopback

One exception exists. An organization that numbers its internal network from public IPv4 space it owns can declare those blocks, and `/login` then accepts a gateway there.

*Transport.* A private address still needs encryption. Developer laptops and any browser used for sign-in must reach the gateway over `https://`, since the device-verification page is served on the same listener. TLS can end at the gateway, with a certificate supplied via `listen.tls`, or at a TLS-terminating ingress in front of it. In both layouts `listen.public_url` in `gateway.yaml` holds the external origin. A plain `http://` origin passes `/login` only for a loopback host: `localhost`, `127.0.0.1` or `::1`.

*Client filtering.* The minimal quickstart configuration places no limit on callers, so the gateway serves any client address that reaches it. Setting `access_control` in `gateway.yaml` limits the addresses it serves.